Even a `zoom` result or a tab-management result tells Claude about a download, with no description written by the application. The Claude API's browser use tool (`browser_toolset_20260801`) inserts the news after the result's text and a blank line, ahead of the Tab Context tab summary if there is one. A sample reads `Download completed with download_id: dl-1, URL: "https://example.com/pricing/price-list.csv". Saved to "/home/user/downloads/price-list.csv". Size: 48213 bytes.` Each such line comes from one download entry in the `state_changes` array of `browser_state`, rendered in entry order.